**Second run of my Access Transparency log verifier. I have yesterday's tree size on disk. How many calls to get today's checkpoint plus proof?**

One. Request a consistency proof from the tree size you saved, and the response carries the latest checkpoint together with the proof. A consistency proof shows that the current log extends the earlier one, and a checkpoint is the signed statement that commits to every entry so far.

The checkpoint endpoint belongs to the first run only, when nothing is saved yet. Every later run against the transparency log (in beta, read through the Compliance API) takes the consistency-proof route. The returned checkpoint is still untrusted, so check its origin line and signatures before you rely on it.